**Troubleshooting: a Claude API research agent bills too many input tokens**

*Symptom:* An agent that searches and reads web pages has high input-token counts, and most of that input is tool results. Inspect what those results contain and match it to a cause.

**Cause 1: Page boilerplate.** Fetched web pages arrive with material unrelated to the task. Use dynamic filtering in the web fetch tool, which keeps that boilerplate out of the context.

**Cause 2: One passage printed several times in a single result.** This happens when a search tool splits a query into sub-queries and prints one list for each. Change the formatter so that each passage appears once, tagged with the queries that returned it, and retain the label that the model uses to cite it. If repeats make up only a small share of input tokens, this fix can be skipped.

**Cause 3: Intermediate results nobody needs.** In a chain of tool calls where only the end product matters, each intermediate result still lands in context. Programmatic tool calling runs the calls from code, so the filtered result is all that Claude reads. Its documentation reports 24% fewer input tokens on agentic search benchmarks, along with a higher score.

*Follow-up symptom:* After deduplication, the agent repeats searches or leaves facts out of its answers.

Check whether the formatter replaces a repeated passage with a pointer like "already shown above". A pointer of that kind may cause the model to search again or to drop facts that it needed. Remove the pointers and use the single tagged copy described under Cause 2. Confirm too that the deduplication touches only the result currently being returned, and that results from earlier turns stay exactly as they were.